Ingrid teaches a programming course and records her lessons with Claude Code. She wants the plugins from one marketplace to stop updating on their own until the recordings are done, so that every video shows the same behavior.

Auto-update is a per-marketplace setting in Claude Code. While it is on, Claude Code refreshes that marketplace after a session starts and updates the plugins installed from it. Ingrid changes it from the plugin panel:

1. In a Claude Code session, run `/plugin`.
2. Go to the **Marketplaces** tab.
3. Select the marketplace to open its menu.
4. Turn auto-update off.

The same menu turns auto-update back on when the course is finished. It is also where she would enable it for a marketplace that is off by default, such as a third-party one.